**How can I tell, mid-stream, when Claude switches from writing text to calling a tool?**

Watch the content block events. A content block is one piece of a message, such as text or a `tool_use` call, and a Claude Messages API stream reports each block with three event types. `content_block_start` fires when a new block begins and exposes its kind in `event.content_block.type`. `content_block_delta` then carries incremental content for each token or chunk. `content_block_stop` fires when the block finishes. In TypeScript, with `stream` from `client.messages.stream()`:

```typescript
for await (const event of stream) {
  switch (event.type) {
    case "content_block_start":
      console.log(`begin ${event.content_block.type}`);
      break;
    case "content_block_delta":
      if (event.delta.type === "text_delta") process.stdout.write(event.delta.text);
      break;
    case "content_block_stop":
      console.log("block finished");
      break;
  }
}
```